Newly hired at a hotel group, Sunil inherits a guest-messaging service that calls Claude in Microsoft Foundry. At his last job he created keys in the Claude Console, so he opens `platform.claude.com` expecting to do the same.

That step doesn't apply to this service. When code calls Claude on a cloud platform, it authenticates with that platform's own credentials. The rule covers Claude Platform on AWS, Claude Models on Google Cloud, Claude in Microsoft Foundry, and Amazon Bedrock in both its `bedrock-mantle` and `bedrock-runtime` forms.

The methods Sunil knew, namely CLI sign-in, Workload Identity Federation, App Attest, and Developer API keys, are for accounts and organizations in the Claude Console. For the guest-messaging service, he asks his team for Microsoft Foundry credentials and uses those.